**Q: Objects started landing in the replacement bucket this morning. That proves the Enterprise Frontier Safeguards cutover is finished and the previous bucket can go, right?**

**A:** No. Seeing objects in the new customer-owned bucket doesn't show that the old one has stopped receiving data. In Enterprise Frontier Safeguards (EFS, beta), a bucket change doesn't take effect right away, and new Sealed Safety Data can keep going to the old bucket for a while, even after the new bucket has its first objects. If you remove the old bucket or Anthropic's access to it early, you can lose new data. For an Amazon S3 bucket, keep both until everything in it is past the retention period and it's no longer listed under **Storage destinations** in the Claude Console.